**I'm posting my plugin's files to Claude's plugin versions endpoint in a form field called `files`, and it acts as if I sent nothing. What's wrong?**

The field name is the problem. Create Plugin Version (`POST /v1/organizations/plugins/{plugin_id}/versions`, part of the Plugins API for Claude Enterprise organizations) reads file parts named `files[]`, with the brackets. A part named plain `files` is not read.

The body is `multipart/form-data`, the same upload format used to create a Plugin. It holds the version's files, each in a part named `files[]`, and an optional `release_notes` field. With cURL, change the flag to this:

```bash
-F 'files[]=@/path/to/file'
```

If you already have code that creates Plugins, its form-building logic carries over to new versions.